**Does turning on context editing knock a request out of zero data retention eligibility?**

Context editing itself is eligible for zero data retention (ZDR), with restrictions applying to Covered Models, so check whether those restrictions affect the model you use. The feature is the beta capability of the Claude Messages API that clears selected content from conversation history. Its edits, tool use clearing and thinking clearing, are applied in real time. The eligibility applies to `/v1/messages` with `context_management`. Don't read it as covering HIPAA, which is a separate status: context editing is not HIPAA eligible.